**Confirming that a named parameter is real and moves geometry**

Two questions need answers for every parameter an engineer wants to vary in a CAD model. Is it a true model parameter, or only a look-alike dimension typed into a sketch? Does dependent geometry regenerate when it changes? Reading the current value and confirming existence comes first. The regeneration test follows, and it need not be destructive: if the CAD tool allows, a small probe change can be made and reverted. Claude is instructed to follow this order in the parametric check of design-space-explore, a skill in Anthropic's Claude for Manufacturing plugin.